Last month a staffing agency's organization switched to a HIPAA-ready Enterprise plan. Its developer now notices that the screening server still receives prompts to Claude but hears nothing about uploads, and the upload controls have vanished from the settings.

This is a plan limit of Inference hooks, the Claude Enterprise feature that holds traffic for an AI security server's allow or deny verdict. Organizations on a HIPAA-ready Enterprise plan, along with a few other organization types, can't use the beta file settings such as **Check files**, and those settings don't show for them. They also can't turn off **Check prompts and tool calls**.

An organization that moves to that plan loses the file checks it had, and the settings page gives no notice. The developer should stop counting on the server's file rules there.